The owner of a small online shop hears from her contractor that credentials for Claude can now be given an end date. Her customer support tool has been running on one that was set up long before. She is anxious that it might have been given a deadline without her knowing and could stop working during a busy week.

It has not. When Anthropic introduced expiration dates for API keys and Admin API keys in the Claude Console, keys that already existed did not change. The expiration is something a person chooses when creating a key.

If she wants a key with an end date, which limits the damage if it leaks, she can create one in the Claude Console and pick a preset (3 hours, 1 day, 7 days, or 30 days) or a custom duration. A key's expiration can be checked by API through `expires_at` in the Admin API.